**Turning a photo and a question into a reply**

Marisol runs a small plant nursery and is building a help feature for her shop's website. A customer should be able to upload a photo of a yellowing leaf, type a question about it and get a written answer from Claude. Her developer needs to know where to send both pieces.

In the Claude API, this is the job of the Create a Message endpoint:

```
POST /v1/messages
```

The request carries a structured list of input messages, and their content can be text, images or both. The model then generates the next message in the conversation. For Marisol's shop, the customer's photo and question go into the input list, and the message that the model generates is the reply shown on the website. A question typed without a photo uses the same endpoint, because text alone is valid content.